Missing data must not be read as good health when a rollout is stuck after canary. If the metric that gates the ramp has gone silent instead of turning red, the likely story is a gate that fails closed, holding the rollout for a signal that is never coming. There are two acceptable ways forward: repair the signal, or get a human to make an explicit decision on the step. The deploy-rollout triage reference in Anthropic's On-Call Kit lists this pattern but labels it unverified, seen once in the fictional INC-158.